After a two-week product launch, the mobile lead of a banking-education app has missed everything published about on-device language models. Her usual catch-up method is an evening of searching site after site.

The Field monitor agent, a Claude Managed Agents quickstart, is instructed to do that sweep from two inputs: a topic and a lookback window, meaning how far back to search. The window defaults to 7 days. Because she was away longer, she supplies the topic "on-device language models" and asks for 14 days.

Its instructions name where to look for posts in the window that match the topic: arXiv, Hacker News, lobste.rs, and the high-signal blogs, namely OpenAI, Anthropic, DeepMind and the well-known substacks. In an ordinary week she can give only the topic and let the 7-day default apply.